**Branching after a review step**

Take a release announcement that Claude writes, then critiques against a checklist, then rewrites in light of the critique. If the application wants to store the critique, score it, or skip the rewrite when nothing is flagged, each of the three steps should be a distinct Claude API call. That separation opens a point for logging, evaluation or branching between every pair of steps. This draft, review and refine sequence is self-correction, the most common form of prompt chaining.